# Reference: how `hipaa-default` checks a mod's file, process and Git calls

Claude Code's `hipaa-default` mod has a `direct-call` rule that hooks `tool.check` where `op` is set, `op` being the name of the call. It refuses a person's mod's file or process call by two rules: `blocked-tool` (a deny covers the call) and `unread-ceiling` (`isCeilingUnread` is set because the call could not be matched against managed deny rules). Each call is checked as an equivalent.

| Mod's call | Checked as |
| --- | --- |
| `$.fs.read`, `$.fs.list`, `$.fs.stat`, `$.fs.exists`, `$.fs.write`, `$.process.run`, `$.process.spawn` | The tool call that does the same: `Read`, `Write` or a `Bash` line |
| `$.fs.remove`, `$.fs.rename`, `$.fs.copy` | `$.fs.write` of each changed path and `$.fs.read` of the path read; then, where a `Bash` or `PowerShell` rule is set, `$.process.run` of `rm` and `rmdir`, `mv` or `cp` |
| `$.fs.write` of non-UTF-8 bytes | Also a line of `tee` with its path |
| Core's Git answer to `$.vcs.diff` | `$.process.run` of `git diff`, `$.fs.list` of each folder down to a file it would name, `$.fs.read` of a file it would patch |
| A web page opened for a mod | `$.process.run` of the opener, with the page's URL |

For the calls in the first row, built-in mods pass as the organization's code does, unless a hook rewrote the call. The bundled `sec-default` mod passes too when it runs `$.fs.stat` on a `.claude` folder or on a settings file or `keybindings.json` in one; `next.origin.provenance` identifies it.

The checks have limits. A content rule holds just the plain form of a command, and once a program runs, neither content rules nor file rules hold what it does. `PowerShell` rules are not matched; one makes a process unreadable where the program is PowerShell or there is no Bash.